Amara is a graduate student who uses Claude without a subscription. Her roommate pays for a plan and codes in the terminal. They compare notes and wonder which of Anthropic's 5.6 models each of them can open.

The answer depends on the plan. On paid plans, both Claude Opus 5.6 and Claude Sonnet 5.6 can be used in the Claude apps and in Claude Code, so the roommate has both models in both places. On the Free plan, Anthropic offers Sonnet 5.6 in the Claude apps. Amara can therefore use Sonnet 5.6 in the apps without paying. Anthropic lists Opus 5.6 only under paid plans, and it lists Claude Code access to these two models under paid plans as well.